**Why is there a `claude-chat-history-second` database on one of our machines? Is it a backup of the Claude for M365 history?**

It is a fallback, not a backup. Claude for M365 normally saves conversations in an IndexedDB database named `claude-chat-history`. On a device where the browser couldn't create that database, the add-in uses `claude-chat-history-second`. Its contents are the same kind: transcripts with their titles and timestamps, plus the files that chat history keeps. Its scope is also the same: one user, one organization, and one Office app. On such a device, both databases can then hold conversations, so look in both when you want to know what chat history is stored there.